Dana's company isn't ready to let Claude work in employees' own browsers. She once noticed that turning off **Allow local MCP servers** stopped the connection, and she has left it that way ever since. An update to Claude Desktop on third-party (3P) is scheduled for next week.

Her workaround ends with that update. The switch blocks Claude in Chrome, Anthropic's browser extension, only on versions before 20.24353.0. In Claude Desktop 20.24353.0 or later, **Allow local MCP servers** doesn't affect Claude in Chrome at all.

The control to use is **Enable for your team**, on the **Claude in Chrome** page in **Organization settings** on claude.ai. Order matters: Dana turns **Enable for your team** off before her devices update, so the extension stays off once the newer version arrives.